**Trying to recover an old header value**

Ines changed the request headers on her organization's telemetry export, and the collector began rejecting deliveries. She hopes the change history still holds the earlier value.

It does not. In Anthropic's Compliance API feed (`GET /v1/compliance/activities`), the activity `platform_telemetry_destination_updated` never includes header names or values. Its `updated_fields` array names the configuration fields whose value changed, such as `"endpoint_url"`, `"headers"` or `"state"`, and `"traces"` when any setting for traces changed:

```json
{
  "type": "platform_telemetry_destination_updated",
  "updated_fields": ["headers"],
  "updates": []
}
```

Previous and current values are recorded for four things only: the endpoint URL, the traces URL, the content mode and the workspaces type. They appear in `updates` as `previous_value` and `current_value`, and the array is empty otherwise. Ines can confirm that headers changed and see the `actor`, but she must get the old value from her own records.